**"Limited to billing customers" defined**

*Limited to billing customers* is a restriction that Anthropic sets on some organizations that pass Claude API access on to their customers. It concerns Linked billing, a beta Claude Platform OAuth feature. A restricted organization must bill every model request to a linked user profile, the record in its organization that stands for a customer, and it can't pay for requests itself. Any model request that doesn't bill a user profile is refused with `linked_billing_required`. Questions about the limit go to Anthropic support or your Anthropic account team if you have one.